**Page one of the Compliance API user preferences list works, but page two returns 400. I only send the `page` token on follow-up requests, since I assumed it remembers my filters. Wrong?**

That assumption causes the error. On `GET /v1/compliance/organizations/{org_uuid}/user_preferences` (beta, Claude Enterprise only), every page request must carry the same `include_unset` and `user_ids[]` values, or the call returns 400 Bad Request. Repeat them, and pass the previous response's `next_page` unchanged as `page`:

```bash
curl --fail-with-body -sS -G \
  "https://api.anthropic.com/v1/compliance/organizations/$ORG_UUID/user_preferences" \
  -H "x-api-key: $ANTHROPIC_COMPLIANCE_ACCESS_KEY" \
  -H "anthropic-version: 2026-10-21" \
  --data-urlencode "include_unset=true" \
  --data-urlencode "limit=100" \
  --data-urlencode "page=$NEXT_PAGE"
```

The `limit` parameter sets the page size. It defaults to 20 and has a maximum of 100.